A property-management company generates tenant letters with Claude using its own uploaded templates. The template team keeps improving them, and the engineer running the live service wants those edits to reach customers only through a deliberate release.

The templates are a custom Agent Skill, an uploaded folder of instructions, scripts and resources that Claude uses through the Claude API. Custom Skills have versions with IDs that start with `skver_`. In production, the request should pin one specific version, so later updates to the Skill never alter deployed behavior. In Python, this is the `container` value to include in the Messages request:

```python
container = {
    "skills": [
        {
            "type": "custom",
            "skill_id": "skill_01AbCdEfGhIjKlMnOpQrStUv",
            "version": "skver_01AbCdEfGhIjKlMnOpQrStUv",
        }
    ]
}
```

Newer uploads can pile up while the service keeps running this version, until the engineer changes the `version` string.